A graduate student named Tomás wants to build a large research assistant, and his plan is to download the most ambitious example he can find and pick it apart. He has never written a line of code with the Claude Agent SDK.

The recommended order is different: a newcomer to the Agent SDK runs a minimal agent first and takes on a full application afterward. Tomás has two small starting points. The Agent SDK quickstart builds a first working agent in TypeScript or Python and includes setup steps. Hello World is a minimal TypeScript project in the `claude-agent-sdk-demos` repository, for people who prefer to clone existing code. With either one running, he can move on to a full demo application.